Elena reviews pull requests for an open-source project, and a contributor has just added an external service connection to the project's Claude Code plugin. She wants a short list of things to verify before approving.

The mcp-integration skill of the plugin-dev plugin, in anthropics/claude-plugins-official, supplies a six-item configuration checklist for a Model Context Protocol (MCP) server, the component that exposes a service's capabilities as tools:

- The server type is specified (stdio, SSE, HTTP or ws).
- The type-specific fields are complete (`command` or `url`).
- Authentication is configured.
- Environment variables are documented.
- HTTPS or WSS is used, not HTTP or WS.
- `${CLAUDE_PLUGIN_ROOT}` is used for paths.

Elena opens the contributor's `.mcp.json` and goes down the list. A URL beginning with `http://` fails the fifth item, and an absolute file path typed into `command` fails the sixth.